# How to get an account status answer from Claude Tag in Slack

These steps show a sales or customer-success team member how to have Claude Tag report on one account, meaning one customer record in the team's CRM.

**1. Open the account or deal channel.** Claude Tag prompts for deal state are Slack messages, and they belong in the channel where the team discusses that customer.

**2. Confirm the channel's connections.** Post this question:

```text
@Claude what can you access from this channel?
```

Look for a Go-to-market connection, for example Salesforce, HubSpot or Gong. Account and deal records come through that connection, so it is required.

**3. If the connection is missing, ask an admin.** An admin can add a connection that the channel lacks.

**4. Paste the account prompt.** Name the account and the details you want:

```text
@Claude what's the state of the Acme renewal? Last activity, open items, and who owns the next step.
```

Replace the Acme renewal with the account you are working on.

**5. Follow the thread.** Claude gathers information from the connected CRM and from what the channel has discussed. Progress updates appear in the thread under your message, and that thread is also where the result is posted.

**6. Read the reply.** For the account you named, it lists three things: the last activity, the items still open, and the person who owns the next step.